Some agent tasks on Claude Platform amount to a chain of tool calls that could be written out as one script. Handled call by call, the chain produces a series of `tool_result` roundtrips, each returning one tool's output to Claude. Collapsing the chain into one code block, written by Claude and run by Anthropic's code execution sandbox, reduces those roundtrips. The name for this approach is programmatic tool calling.